**I'm new to this. All our notes on a prospect live in Google Drive. Do I have to paste them into Claude one by one to get a proposal deck?**

No. Enable the Google Drive integration in Claude, which connects Claude to the files in your Drive. Once it is on, Claude can search for your documents and pull from them while it builds the sales proposal presentation.

The kinds of files worth drawing on are discovery call notes, the client's RFP (request for proposal), any competitive analysis your team has written, and past proposals. With that access, the deck is based on your real client materials rather than on a summary you typed from memory.